# The MCP Transports Working Group: Purpose and Core Subject Matter

The Model Context Protocol (MCP) has a working group (WG) dedicated to transports. The Transports Working Group evolves MCP transport bindings and the protocol architecture adjacent to them. Its aim is that implementations stay interoperable, scalable, reliable, and easy to operate, whether they are deployed locally or remotely.

**What the group produces.** There are four kinds of output: transport proposals, SEPs (the form in which an agreed solution is presented to MCP's Core Maintainers), implementation evidence, and guidance. The GitHub repository `modelcontextprotocol/transports-wg` holds the group's current technical focus and proposal strategy. That repository also has a mission statement, which supplies supporting context but cannot widen the boundaries set by the group's charter.

**Transport bindings.** The first in-scope area is the binding itself, which includes:

- framing and delivery
- request and envelope metadata
- cancellation and termination
- connection lifecycle
- backward compatibility
- the behavior of existing and future MCP transports

The line between a transport binding and core protocol semantics is drawn by the transport overview in the current MCP specification.

**Scalability and reliability.** A second area concerns how transports cope with load and failure. It takes in transport-level connection management, resource efficiency, multiplexing, load distribution, error handling, reconnection, and resumption. It also includes the delivery and ordering guarantees that a binding offers, so a question about whether a given binding preserves message order belongs to this group.